# Questions about system access and automation for contract review in Claude Cowork

**Who decides what Claude can reach?**
You do. Each tool that Claude should use is added as its own connector, and permissions and access stay under your control.

**Can Claude deliver redlines as tracked changes?**
Yes, through the Microsoft 365 connector. It drafts the redlines as tracked changes in the Word file and saves to SharePoint.

**Which connector reads our precedent library?**
The iManage connector does. From the matter workspace it reads the precedent library, prior redlines and the incoming draft.

**What does the NetDocuments connector read?**
It reads the incoming draft and your contract playbook from the matter workspace. The clause table, which rates each clause green, yellow or red, goes to your working folder, the local folder selected in the Claude desktop app.

**How does Ironclad differ?**
The Ironclad connector takes the counterparty draft and the playbook from the Ironclad workflow. Both the clause table and the redline are written to the working folder.

**Can the first-pass review run without someone starting it each time?**
A scheduled task handles this. Ask Claude to set one up, or open **Scheduled** in the sidebar. A typical task fires on weekdays at 9am, looks in `Contracts/Intake` for new files, and runs /review on each. That skill comes from the Commercial Legal plugin and checks an agreement against your playbook. For every file, the clause table and redlined draft are saved to a subfolder named for the counterparty.